Questions that go unanswered on launch day drain the momentum of a Claude Code rollout. Two preparations from the Claude Code communications kit address this. One specific person is named as responsible for responding during the first 48 hours. A single destination for questions is also set up in advance and linked from the announcement, so employees know where to post. In the kit, that destination is a channel called `#claude-code`.